For photo and PDF work in Claude, a user can ask for retouching, edits and added effects on photos, or for highlighting, editing and redaction in PDFs; these requests go through Adobe's interactive connector. Prioritizing pipeline tasks and follow-ups, and then acting on them in Claude, is handled through HubSpot's interactive connector. Anthropic listed both as available in Claude in its announcement of November 10, 2026.